Cost levers on the Claude API come in two kinds. Free wins lower spend with no loss of output quality: prompt caching, input-token hygiene, loop hygiene, output-token hygiene and batch processing. Tradeoff levers exchange cost for intelligence: budgets, effort, model choice and multi-model architectures. The free wins are worked first and the tradeoffs last, since each tradeoff changes what the model can do, and pushing one too far gives up quality that the free wins never touch.